**How a Bundle entry states its operation**

Every entry in a FHIR batch or transaction Bundle request has to say which operation it wants and where. It does so with two fields, `method` and `url`. Creating a patient uses POST to `Patient` and, in the examples from Anthropic's `fhir-developer` skill (Claude for Healthcare plugin), comes with a `resource` alongside. Reading patient 123 uses GET and brings no `resource`. Both fields sit in the entry's `request` object.

```json
"request": {"method": "POST", "url": "Patient"}
```

```json
"request": {"method": "GET", "url": "Patient/123"}
```